Define Variables is the third step of the Template Creation Guide in the legal-response skill of Anthropic's Legal Productivity Plugin. It separates what changes with each use of a template, such as names, dates and specifics, from what stays the same, such as legal requirements and standard language. The guide calls for clear variable names written in double braces and gives three examples: `{{requester_name}}`, `{{response_deadline}}` and `{{matter_reference}}`.